**Q: To save context, our app goes back and shortens old turns in a chat. Is that risky on the 5.6 models?**

It can be. On December 21, 2026, Anthropic named three kinds of conversation edits that can break code on the new models: changing a conversation's system prompt, its tools, or its earlier messages. Shortening old turns is an edit to earlier messages.

The warning applied to both upgrade paths:

- Claude Opus 5.5 to Claude Opus 5.6 (`claude-opus-5-6`)
- Claude Sonnet 5.5 to Claude Sonnet 5.6 (`claude-sonnet-5-6`)

Each new model has its own migration checklist. Work through the Claude Opus 5.6 or Claude Sonnet 5.6 checklist, whichever matches your target, before switching. Look for code that alters the system prompt or tools mid-conversation too.